A student building a task board on the email agent demo in `anthropics/claude-agent-sdk-demos` wants an overdue notice marked as a warning. She copied a two-argument notification call into one of her action handlers and is puzzled that it doesn't match the types there.

The demo's UI State and Components Specification defines `notify` differently in two TypeScript contexts. `ComponentContext`, which components use for backend operations through lifecycle hooks, accepts an optional type. `ActionContext`, which is passed to action handlers, takes only a message string:

```typescript
// ComponentContext
notify(message: string, type?: 'info' | 'success' | 'warning' | 'error'): void;

// ActionContext
notify: (message: string) => void;
```

For a typed notification she calls `notify` on `ComponentContext` and passes `'warning'`, or one of `'info'`, `'success'` and `'error'`. Inside the action handler she drops the second argument and calls `context.notify` with the message alone.